**Q: People keep telling me to avoid computer use on the Claude API. When is it actually the right call?**

Use it when the task needs arbitrary GUI (graphical user interface) interaction that more specific tools can't reach. Typical cases are:

- Legacy software that has no API.
- Visual verification steps, where the result has to be checked on screen.
- Workflows that span multiple desktop apps.

It suits these because Claude operates a full desktop through screenshots plus mouse and keyboard actions. The caution you heard has a basis: computer use is the slowest option, so narrower tools are preferred when they cover the use case, and a task that stays inside a web browser fits browser use better. Declare it as `{ "type": "computer_toolset_20260801" }`.